**The four steps of BM25**

BM25 (Best Match 25), a lexical search algorithm used in RAG (retrieval-augmented generation) systems, handles a query in four steps, as taught in Claude Academy's course "Building with the Claude API":

1. Tokenize the query into individual terms.
2. Count term frequency across all documents.
3. Weight terms by importance, with less frequent terms scoring higher.
4. Find the best matches, meaning documents with more instances of the higher-weighted terms.